Marcus is an IT consultant who is an Owner in his own firm's Claude organization. A client has added him to theirs as a member and asked him to get Claude answering in their Slack channels by Friday. He expects his Owner status to be enough.

It isn't, because Claude roles are assigned per organization. Claude Tag, the Team and Enterprise feature that has Claude working in Slack channels, can be set up only by an Owner of the organization being set up. Setup pairs a Slack workspace and turns Claude Tag on, and both actions are reserved for Owners.

Marcus has two ways forward. He can ask one of the client's existing Owners to run setup, or he can have that Owner promote him at `claude.ai/admin-settings/members`. After the promotion, he can run setup himself at `claude.ai/admin-settings/claude-tag`.